**Troubleshooting: RAG Answers Come from the Wrong Part of a Document**

**Symptom.** A Retrieval Augmented Generation (RAG) application built with the Claude API returns an entirely wrong answer. For instance, a user asks "How many bugs did engineers fix this year?" about a document covering both medical research and software engineering, and the reply discusses medical research.

**Likely cause.** Look at the chunks, the document pieces inserted into the prompt. The medical text may have been pulled in merely because "bug" occurs there with another meaning. Splitting documents is one of the most critical stages in RAG: it directly affects the whole system's quality, and a weak strategy lets irrelevant context reach the prompt.

**What to check.** If the pipeline uses size-based chunking, which cuts text into equal-length strings, print a few chunks and look for its known faults:

- words broken in the middle of a sentence
- chunks missing important context from nearby text
- section headers detached from the content they introduce

**Possible fix.** Structure-based chunking splits at headers, paragraphs and sections, so every chunk is a complete section and is as clean and meaningful as chunks get. For Markdown, this Python function cuts at each `## ` header that follows a newline:

```python
import re

def chunk_by_section(document_text):
    pattern = r"\n## "
    return re.split(pattern, document_text)
```

The medical research and software engineering sections then land in separate chunks.

**When the fix does not apply.** Structure-based chunking depends on guarantees about document structure, such as well-formatted Markdown. Many documents in practice are PDFs or plain text lacking clear markers, and those need another strategy.